**A service account you know exists is reported as absent**

When the Claude API tells the Anthropic Terraform provider that a service account, workspace service account or federation resource is "not found", check the credential before assuming the object is gone. An API key would have been refused clearly, but federation profiles and logins get this ambiguous reply in two cases. Either the login's owner is no longer an organization admin despite the login having the right scope, or the profile or login simply lacks that scope, `org:admin`.